The product manager of an asthma action-plan builder is filling out a customer's questionnaire that asks, "Does your AI vendor's agreement cover everything you use, without exceptions?" One planned capability is still in preview status.

The accurate answer lists exceptions. Under HIPAA readiness, Anthropic's arrangement for protected health information (PHI) on the Claude API, beta features are generally not covered by the Business Associate Agreement (BAA). A beta feature is covered only when the feature eligibility table in Anthropic's API and data retention documentation explicitly lists it as eligible. Flagged content and legal holds also fall outside HIPAA readiness.

Before PHI goes through the beta feature, the team looks it up in that table and checks the signed BAA, which officially determines what is covered. A request that succeeds isn't proof of coverage. If the feature isn't listed, PHI stays out of it.